**Q: Can Claude on Amazon Bedrock be tailored with our own data, or are we limited to the models as they come?**

You aren't limited to the models as they come. Amazon Bedrock lets you customize Anthropic's Claude models with your data, and that customization is done privately. The techniques available for this include fine-tuning and Retrieval Augmented Generation, usually shortened to RAG. A natural order of work is to experiment with the Claude models in Bedrock first, evaluate them for your use case, and then apply a technique such as RAG or fine-tuning to bring in your own data.